**Where the content of a first Skill draft comes from**

Table names, field definitions, a filtering rule like "always exclude test accounts," common query patterns: a developer might type all of these while prompting Claude through a BigQuery analysis with no Skill loaded. Once the task is done, whichever of that context would serve similar jobs in the future, above all what had to be repeated, is the reusable pattern. It becomes the raw material that Claude A, the authoring instance, can turn into an Agent Skill.